**`attributionProject` on a Claude apps gateway**

`attributionProject` is the Claude Code setting that normally names a claude.ai Project for usage reports. On a Claude apps gateway, usage reports can't show usage by Project, so the key serves another purpose there. If the administrator set `admin.billing_group_tag`, give the key one of your identity provider (IdP) groups, and your spend is logged under that billing group.

```json
{
  "attributionProject": "<one of your IdP groups>"
}
```

Both the gateway and your machine need v2.1.327 or later.